The `handbook-updates` skill in Anthropic's employment-legal plugin states three things that it does not do. It does not approve handbook changes, which HR or legal leadership does. It does not communicate changes to employees. It also does not track acknowledgments, although its ready-to-publish checklist includes an item for the acknowledgment process if one is required.